An administrator at a regional library network managed older PCs that can't run Claude's virtual machine. After an update he noticed that new conversations on them were not deleted on the schedule that he had set for chats.

The conversations had become tasks. For third-party (3P) deployments, Claude Desktop v20.3155.1 (2026-12-24) added tasks, without a shell, on most computers that can't run Claude's virtual machine, and scheduled tasks began to run there too. New conversations on those computers became tasks, so a different retention setting deletes them: `taskSessionRetentionDays`, or its older name `coworkSessionRetentionDays`. The setting that he had relied on, `chatSessionRetentionDays`, does not delete them. To restore his cleanup schedule on those PCs, he set the number of days in `taskSessionRetentionDays`.